# Which browser tool fits the job? A guide for the beta Messages API

Four tools in the browser toolset of the Claude Platform's beta Messages API cover different needs. The viewport, mentioned below, is the browser area in which coordinates are measured in pixels from the left and top edges.

**To capture what the viewport shows now, use `screenshot`.** Its input type, `BetaBrowserScreenshotInput`, has one optional parameter, `tab_id`.

**To see which requests a tab made, use `read_network`.** It lists one request per line with its method, URL, status, MIME type and timing. The list covers what was recorded since the driver attached to the tab and since the last read. If the tab predates the attach, do not treat an empty answer as proof that no traffic occurred.

**To get the page's structure, use `read_page`.** It returns an accessibility tree, and its output stops at a cap of 50,000 characters. If a read goes over the cap, narrow it by passing `ref` (an element reference) or by choosing a smaller `depth`.

**To right-click, use `right_click`.** The tool, whose input type is `BetaBrowserRightClickInput`, can be aimed in two ways: at a viewport coordinate, or at an element identified by reference.

**If the work concerns a tab other than the active one,** set `tab_id`. The `read_network`, `read_page` and `screenshot` tools each accept it as an optional string or null. Without it, each of them acts on the active tab.